**New members start here** is a seat tier option in Claude for Government that lets an admin pick the tier on which new members start. Release 2026.10.01.1 added it to self-managed seat tiers. Release 2026.11.05.1 later added it to Anthropic-managed seat tiers and reported that, if the tier is full, a new member who signs in gets no seat and directory sync (SCIM) doesn't add or re-enable the member.